Couples using a wedding-planning assistant build up weeks of decisions in one thread, and its developer wants a thread to survive when his code accidentally edits earlier content. On models with preserved thinking, such as `claude-sonnet-5-5`, that edit invalidates the thinking blocks produced before it that sit after the edited content.

Make the failure visible first. Every Claude API request carries the beta header `anthropic-beta: thinking-binding-controls-2026-08-01` and this setting, which turns the failure into a 400 error on every model:

```json
{
  "thinking": {
    "type": "adaptive",
    "block_binding": {
      "prefix_mismatch_behavior": "error"
    }
  }
}
```

When the 400 says "The block is bound to a different conversation", log it and change the value to `"drop_block"`, which drops the invalid thinking, for that thread alone. Save the choice with the thread so all its later requests use it, because the API doesn't remember it. Then resend once.